**Q: New to this. At the most basic level, what happens when an agent trips an anomaly alert?**

Under the Foundation tier of automated response in Anthropic's Zero Trust for AI agents guide, the alert goes to security operations for investigation, along with triage context drafted by a model. Before a human sees the alert, a triage agent produces a structured disposition that the guide summarizes as "query, think, report." Organizations at this tier also establish response procedures for common alert types. Automatic containment, such as terminating sessions, is introduced one level up at the Enterprise tier.